**We're on Claude Opus 4.8 with stock settings. If I move to Claude Opus 5 and drop effort to `low` to save money, do I end up with worse results than I have today?**

On Anthropic's coding benchmark, the result was better and cheaper. Claude Opus 5 at `low` effort beat Claude Opus 4.8 at its default on Anthropic's SWE-bench Pro subset, counted over 478 problems, for about 30% of Opus 4.8's cost per solved task. Effort is the request setting that trades cost for intelligence, and a newer model at a low setting can outscore an older one at its default. The Claude Opus 5 `low` figure comes from one run on this one benchmark, so repeat the comparison on your own tasks.